On a whiteboard at a podcast network, the platform team has drawn three boxes: an existing Claude organization for transcript cleanup, another for ad-copy drafts, and a third that doesn't exist yet. They intend to sort out which ones join Anthropic's program while clicking through the screens.

For Enterprise Frontier Safeguards (EFS), in beta, on Claude Platform, that list belongs in the planning stage. An organization can't use EFS until it's linked to the company in the Verification Portal, Anthropic's site for applying to programs, so each existing organization that needs EFS has to be linked. The network can't undo a link itself. As for the third box, when a company picks a new organization during setup, the portal usually creates it as the EFS terms are accepted.